**jdtls-lsp: installing the server on Linux**

jdtls-lsp is the Claude Code plugin for the Java language server Eclipse JDT.LS, and its Linux instructions depend on the distribution. On Arch Linux, the server comes from the AUR (Arch User Repository) and is installed with `yay`. Every other distribution requires manual installation.

```bash
# Arch Linux (AUR)
yay -S jdtls

# Other distros: manual installation required
```